Dmitri, a contract developer who works in Claude Code on a Max plan, wants to prepay a large balance and draw on it slowly across several years of busy stretches. He asks whether the money will still be there.

What he would be buying is usage credits, which keep Pro, Max and Ultra plans working at standard API rates once included limits are used up. Their lifespan depends on the purchase date. As a general rule, credits bought on or after December 7, 2026 last 12 months from purchase, whether they come from a one-time purchase, a usage bundle or auto-reload, and whatever is unused is then removed. Credits bought before December 7, 2026 have no expiry. Certain jurisdictions have different dates, covered in the Consumer Credit Terms. For newer purchases, Dmitri should buy what he expects to use within a year.